**Q: I'd rather not use the `run_demo.py` launcher and want to start each process of the commerce-agents retail example myself. What are the commands?**

First run `npm ci` inside `examples/` of the anthropics/commerce-agents repository. After that, start the API with uvicorn and each web app with `npm run dev` from its own directory:

```bash
uvicorn retail.api.main:app --app-dir examples --reload --port 8000
(cd examples/retail/storefront-web && npm run dev)     # :3000
(cd examples/retail/merchant-web && npm run dev)       # :3100
```

The uvicorn command serves the retail API on port 8000. The storefront app in `examples/retail/storefront-web` comes up on port 3000, and the merchant portal in `examples/retail/merchant-web` comes up on port 3100.